In a Sorbet project, a message written as `{role: "user", content: "Hello, Claude"}` works for a Claude API call but isn't typesafe. The Anthropic Ruby SDK includes comprehensive RBI definitions and offers classes in its place. Swap the hash for `Anthropic::MessageParam.new`, or build the entire request as an `Anthropic::MessageCreateParams` object named `params` and send it with `anthropic.messages.create(**params)`.

```ruby
anthropic = Anthropic::Client.new
anthropic.messages.create(
  max_tokens: 1024,
  messages: [Anthropic::MessageParam.new(role: "user", content: "Hello, Claude")],
  model: Anthropic::Model::CLAUDE_OPUS_5_6
)
```